**Q: I assumed teenagers could sign up for Anthropic's consumer products and have Claude make realistic photos. Is that right?**

Both assumptions are mistaken. Anthropic restricts its first-party consumer services to users who are 18 years and older, so a teenager under 18 is not an eligible user. Claude also does not produce photorealistic image or video output. The age limit concerns Anthropic's own consumer services. A developer whose product lets minors interact directly with Anthropic's models should refer to the Guidelines for Organizations Serving Minors, which set out the additional safeguards that Anthropic requires for that audience.